Behind a corporate proxy, signing in to Claude Code through OAuth or passing its connectivity checks can fail on an SSL certificate error. As of March 11, 2026, such failures came with actionable guidance that addressed the proxy case and pointed to `NODE_EXTRA_CA_CERTS`. Claude Code 2.1.73 was the version that introduced this certificate-error guidance.